**Has Anthropic written anything about a health insurer using Claude agents to sign up doctors? I'm trying to find the reference.**

Yes. The article is "How Curative is building a national provider network with agents on Claude," published on November 10, 2026 and written by Camy Pearson and Michael Segner. It belongs to Anthropic's series "How startups build with Claude." The piece described how Curative, a health insurer, built a hierarchy of agents on Claude to sign contracts with medical providers about 50 times faster than its team did in 2025. Curative's stack is listed as the Claude Platform, Claude Code and a bespoke claims system.